A release engineer at a medical-device software team grants write access to the whole project folder in his `sandbox-exec` profile, then notices that this includes each repository's Git configuration. The profile is used by the corporate launcher that starts Claude Code for Code sessions in Claude Desktop on 3P on macOS, and commands that Claude runs have the same access as Claude Code.

The profile should keep commands from writing `.git/config` and `.git/hooks` and from moving `.git`. Claude Code's own sandbox does this, and it denies other paths there as well. He should match these locations by pattern, not by one full path to a single checkout.

Developers need a warning about the side effect. With these denials in place, commands that run `git init`, `git clone`, `git remote add`, or `git worktree add` fail inside the sandbox.